Pre-built Anthropic skills cover common document work for agents in Claude Managed Agents (beta). Their short names map to formats as follows: `pptx` handles PowerPoint, `xlsx` handles Excel, `docx` handles Word, and `pdf` handles PDF. Every workspace already has them, so they can be attached to an agent with no creation step. Custom skills differ on this point, since you author them and upload them to the workspace first.